At most ten schema columns, each with a similarity of at least 0.3 to the question, reach Claude in the retrieval-based prompt of the Claude Cookbook's Text to SQL guide (September 23, 2024). The hits are written as lines such as `Table: employees, Column: salary, Type: REAL` and replace the complete schema in the guide's chain-of-thought prompt, which `generate_prompt_with_cot(schema_info, query)` assembles. The Python function that ties these steps together is `generate_prompt_with_rag`, and its retrieval call reads:

```python
relevant_schema = vectordb.search(query, k=10, similarity_threshold=0.3)
```